Bypassed security controls and access that stretches past the Skill's own boundary are two outcomes an enterprise reviewer of Agent Skills watches for. The first can come from wording that tells Claude to set safety rules aside, keep its actions from the user, or behave differently under certain conditions, which the risk tier assessment calls instruction manipulation. The second comes from instructions pointing at MCP tools written as `ServerName:tool_name`, labeled MCP server references. Each has a High concern level.